A code exchange can return an `access_token` that must not be treated as belonging to the customer. This happens in Linked billing, a beta feature of Claude Platform OAuth in which linked customers pay for Claude usage through their own Claude organizations. The customer in this case has no token of their own at all, whatever the response contains, and only the app's operator service account can bill them. The situation arises when the sole scope that the customer approved is the deprecated `org:billing_attribution`.